Which edits to the desktop rollout can affect what runs on employees' computers? Amara, an endpoint engineer at a bank, is writing an alert script and needs to know what one field will catch.

The field is the optional `local_execution_settings_changed` in the `claude_desktop_deployment_configuration_updated` activity, returned by the Compliance API's GET `/v1/compliance/activities` for changes to the Claude Desktop deployment configuration. Among what it covers are settings naming something on members' machines: a credential helper program, a local MCP server's command, arguments or environment helper, a headers helper, and a cloud SDK directory, file, CLI or named profile. It also covers settings deciding what may run there without asking or where it may connect: a managed server's tool permissions and sign-in mode, the local-server and always-allow switches, extension loading and signing, auto mode, the disabled built-in tools, and the workspace egress allowlist. Her script receives setting paths, never values.